**Skills in the itinovo CRM plugin**

The Claude marketplace listing for the itinovo CRM plugin shows skills that include confirm-with-suppliers, follow-up-open-quotes, import-clients, load-supplier-price-list, log-client-emails and offer-to-template. Each is a named task that a user can carry out on itinovo, a CRM for travel agencies, tour operators and DMCs, by talking to Claude.